An engineer working on a podcast-transcript summarizer wants a lower Claude bill and has listed a dozen combinations of model and effort setting. Running the full eval on each would use up most of the money set aside for the experiment.

Some of those rows may not need a run at all. Before spending on a Claude cost-reduction search, do paper arithmetic with the rate card, the price sheet for the models under consideration. That calculation can exclude whole configurations with zero eval runs.

In practice, she takes the token counts she already has from the summarizer's current runs and works out what each candidate would plausibly cost, using one stated pricing basis: the same price sheet, the same choice on cache adjustment, and either promo or standard prices throughout. Configurations that cannot come out cheaper on paper are crossed off, and the eval budget goes to the rest.